# Questions and answers: less common method shapes in the Anthropic TypeScript SDK beta

Many methods under `client.beta` in the Anthropic TypeScript SDK are named `create`, `retrieve`, `list` or `delete` and return a typed object. The methods below depart from that pattern in name, location or return type.

**Which file and skill methods return a `Response`?**
The two download methods do. `client.beta.files.download(fileID, { ...params })` reads GET /v1/files/{file_id}/content, and `client.beta.skills.versions.download(version, { ...params })` reads GET /v1/skills/{skill_id}/versions/{version}/content. Both paths end in /content.

**What reads a file's details without its content?**
The method is named `retrieveMetadata`. `client.beta.files.retrieveMetadata(fileID, { ...params })` calls GET /v1/files/{file_id} and returns `BetaFileMetadata`.

**Can a skill version be downloaded outside the beta namespace?**
The non-beta `client.skills.versions` offers `create`, `retrieve`, `list` and `delete`, with no download method. Downloading a version's content goes through `client.beta.skills.versions`.

**Which beta resource has methods without an HTTP path?**
Webhooks is such a resource. It has `client.beta.webhooks.parseUnverified(body)` and `client.beta.webhooks.unwrap(body)`. Each accepts a `body` argument, and the SDK lists each one as returning `void` with no endpoint attached.

**Are a user profile's enrollment URL and action URL created by the same method?**
No, they have separate methods, paths and return types. `client.beta.userProfiles.createEnrollmentURL(userProfileID, { ...params })` sends POST /v1/user_profiles/{user_profile_id}/enrollment_url and returns a `BetaUserProfileEnrollmentURL`. `client.beta.userProfiles.actionURLs.create(userProfileID, { ...params })` sends POST /v1/user_profiles/{user_profile_id}/action_urls and returns a `BetaUserProfileActionURL`. The first path segment after the profile ID is singular for enrollment (`enrollment_url`) and plural for actions (`action_urls`).